Kwame, a marketing assistant, installed a bundle in Claude that brought several task helpers with it. Now he wants to pause them for a while and is hunting for an on/off control for each one separately.

The bundle is a plugin, and the helpers inside it are skills, directories of instructions, scripts, and resources that Claude loads for specific tasks. In the Claude apps, skills that come inside a plugin turn on and off together with that plugin, so the plugin is the thing to control. Kwame goes to his plugins list at https://claude.ai/customize/plugins/yours, opens the plugin's page, and manages its skills from there. Removing a single one isn't an option either, because a skill that is part of an installed plugin can't be removed.